One version with no scan result, listed beside another scanned version that shows something else, points to a scan that could not run and must be replaced by a new one. When all scanned versions in the list look alike, including those whose scan had `completed`, results may be unavailable for now, so skip uploading and look again. Start by rereading the version after a few minutes, list the versions next, and follow any changed result for it. These checks in the Claude Plugins API apply to the reason `scan_unavailable`, written with hyphens under the `ce-plugins-2026-09-01` beta.